**Q: I'm fairly new to auto mode in Claude Code. When it blocks something Claude tried to do, what does Claude actually get told, and does the whole task halt right there?**

Claude receives a denial message, and Claude Code 2.1.268 improved what that message contains. It now names the rule that blocked the action. It also asks Claude to do two things before stopping to ask you: try a safer method, and finish any work that is unrelated to the blocked action. So the message directs Claude to keep going where it can first and to bring the question to you after that.